**`url_not_allowed` from web fetch: what's the full list of things to check?**

On the Claude API, the web fetch tool returns that code when a rule blocks the URL. Work through two groups.

First come the domain filtering rules. These include the `allowed_domains` or `blocked_domains` fields on the tool, and also your organization's settings, so look beyond your own request.

Second come Anthropic-side restrictions. Examples are private addresses, `robots.txt`, and URLs that appear to contain a credential, such as an API key, that you didn't provide in the system prompt or a user message.

A different code covers a site that fails with an HTTP error: that is `url_not_accessible`. A URL that never appeared in the conversation gives `url_not_in_prior_context`.